**Spotted `scope_id` in a teammate's pull request for our Managed Agents worker. What is it scoping, exactly?**

It ties a file listing to one Claude Managed Agents session. In TypeScript, set `scope_id` to `session.id` on `client.beta.files.list` and send the beta flag `managed-agents-2026-04-01` with it:

```typescript
const files = await client.beta.files.list({
  scope_id: session.id,
  betas: ["managed-agents-2026-04-01"],
});
const outputs = files.data.filter((f) => f.downloadable);
```

The result covers the files associated with that session, which means the input files you mounted as well as the agent's outputs. When reviewing the pull request, check that entries whose `downloadable` field is false are skipped before any call to `client.beta.files.download`.